Curious how the pipeline's security scan behaves, a mobile developer called Andre invokes it in his own checkout. It stops with a single line.

He ran the ci-review skill of the Claude Security plugin for Claude Code, and that skill begins by reading a probe file, `.git/claude-security-probe.json`. When the file is missing, the skill stops and says that the command is for the plugin's GitHub Action and that typing `/claude-security` is the way to scan there.

The probe file supplies the run's settings. `effort` is the scan's effort tier. A `change_scan_effort` of `high` equals typing `--change-scan-effort high`. `reports` names the folder for the report directory, and `pull_request.merge_base`, when it is a sha, is the scan's base. The file can also carry `branch_scan`, `fixes_only`, `suggest_patches` and `previous_findings`. For a local scan, Andre types `/claude-security`.